To show users why an MCP server and a skill belong together, a pitch can give each a role and then state the combined result. In Anthropic's example, access to a team's Linear projects comes from the MCP server, knowledge of the team's sprint planning workflow comes from the skills, and AI-powered project management is what the pair enables. "The Complete Guide to Building Skills for Claude" files this advice under "Highlight the MCP + skills story."